**Why would a sandbox image need netcat? Someone added `nc` to our Kubernetes image for self-hosted Claude Managed Agents and I was about to strip it out.**

Leave it in. On Kubernetes, the sandbox's startup checks call `nc`, which makes it the one extra package that a custom sandbox image needs there. It comes on top of what every custom image for a self-hosted Claude Managed Agents server requires: Git 2.38 or later, `curl`, `jq`, and ripgrep.

Not just any build of `nc` qualifies. The one you install has to support the `-z` and `-w` options as well as IPv6, so confirm all three before you swap in a different variant or change your base image.